`integrity_flags` is a list-or-null column on every entity tab of the consolidated dataset in the claude-for-manufacturing plugin. It lists named failures of the integrity checks defined in the `data-consolidate` skill's `join-keys.md`. There are eight names: `sign_convention`, `mixed_sign`, `end_before_start`, `duration_mismatch`, `ncr_part_differs`, `ncr_dated_before_wo`, `future_timestamp` and `units_conflict`. The column is null when the row has none of these failures.